**One credential, several workspaces: how does a request pick?**

*Hey, quick one. One of our credentials is good for three workspaces, and another service has a Developer API key made for just one. How does each Messages API call end up in the right place?*

The two cases work differently on Claude Platform. With the credential that covers more than one workspace, you choose the workspace yourself by sending the `anthropic-workspace-id` header on the request. With the Developer API key for one workspace, the key's scope sets the workspace.

Take care with both if you offer Enterprise Frontier Safeguards (EFS) to customers. A Messages API request goes through the workspace that its credential acts on, and one routed through the wrong workspace can succeed without EFS.